Two days are blocked out on the sprint board of a hotel-review analyzer: one to find the new endpoint, one to provision a new secret. The team's Claude organization is about to start receiving records of Anthropic employees viewing its prompts, and the developer assumes a fresh integration is needed.

He can delete both tasks. Access Transparency, available to eligible customers, requires no new endpoint and no new credentials. Its `anthropic_access` activities arrive in the Compliance API Activity Feed that the team's nightly export already reads, under the Compliance Access Key it already holds. Existing audit, export and SIEM (security information and event management) integrations keep applying.

Setup work is needed only where the Compliance API is off for the organization. In that case the Compliance API must be turned on and a key created before the events can be received.